When a conversation that began under one account or organization is about to continue under another, Claude Code 2.1.339 stops and asks in the terminal first. The user can leave, switch the login, or carry on in a copy of the conversation. People who don't want the dialog titled "This session belongs to another account" got two ways out in that release: choosing "don't ask again" inside it, or switching it off with this setting:

```
CLAUDE_CODE_DISABLE_ACCOUNT_DIALOG=1
```